The renewal-tracker skill, part of the commercial-legal plugin in Anthropic's claude-for-legal GitHub repository, works in four modes around a renewal register of contracts. Mode 1 ingests a renewal that a contract review hands off. Mode 2 reports which cancel-by deadlines are coming up. Mode 3 scans the CLM (the team's contract management system) or the e-signature tool to populate the register. Mode 4 reports cancellation windows that have already been missed.